**Pull request review: a Python build agent adopts a beta feature**

The agent runs builds on `claude-opus-5-6` with async tools, meaning it answers each slow call with a `tool_result` whose `status` is `"running"` and sends the outcome later. This pull request adds server-side `fallbacks`, a beta feature of the Claude Messages API.

**Comment 1: the description.** It says async tools forced the move to beta. They did not; they need neither a beta header nor the beta call. `fallbacks` is the reason for `client.beta.messages.create`, and the header to send is the one belonging to `fallbacks`. Please correct the text.

**Comment 2: imports.** The diff changes the `create` call but still annotates with these:

```python
from anthropic.types import ContentBlock, MessageParam, ToolResultBlockParam, ToolUnionParam
```

Use the beta counterparts:

```python
from anthropic.types.beta import (
    BetaContentBlock,
    BetaMessageParam,
    BetaToolResultBlockParam,
    BetaToolUnionParam,
)
```

**Comment 3: the rewritten loop.** Please revert it. The Python SDK's beta types support `status` and the wait tool just as the regular ones do, and the same holds for TypeScript. Only the call and the type names should differ, so this entry stays exactly as it was:

```python
{"type": "wait_20261101", "name": "wait", "max_wait_seconds": 600}
```

**Comment 4: the failure branch.** The new code builds a result dictionary that contains `"status": "failed"` and also `is_error`. A single `tool_result` block may not hold both fields. Keep `status` and drop the other:

```python
{"type": "tool_result", "tool_use_id": tool_use_id, "content": "Missing input: package", "status": "failed"}
```

If a helper is what adds `is_error`, write the block by hand as above.